A budget signal, in the proposal-builder skill of Anthropic's Small Business plugin, is anything a customer says about money, and it has its own line in the summary Claude extracts before a proposal is drafted. The skill's discovery extraction reference illustrates it with the remark "Last time we paid around 8" and calls that sentence the most valuable one in a call transcript.